An app running on `claude-sonnet-4-6` can already send a JSON schema for its responses, and it keeps that ability on `claude-sonnet-5`, `claude-sonnet-5-5`, or `claude-sonnet-5-6`. On the Opus side, the choices run from `claude-opus-4-5-20251101` through `claude-opus-4-6`, `claude-opus-4-7`, `claude-opus-4-8`, `claude-opus-5`, and `claude-opus-5-5` to `claude-opus-5-6`. Check the schema when switching, because Claude 5.5 and earlier models have some different rules and limits. All of these models support Claude structured outputs.